**Grouping directories in an eval suite**

A grouping directory in a Claude Code plugin eval suite is a directory that isn't itself a case and has cases nested beneath it. A case is a directory containing `prompt.md`, `case.yaml`, or both, so the group folder should hold neither file. A case directory can't serve as a group, because everything inside it, including `graders/` and fixture files, belongs to that case when `claude plugin eval` runs.